An accounting app reads scanned invoices with tiny line items. To keep the print legible on an earlier Claude model, the developer sliced each scan into pieces no longer than 1,568 pixels and sent them separately.

Claude Opus 4.7 supports high-resolution image input, which lifts the maximum from 1,568 to 2,576 pixels on the long edge. The increase improves performance on document analysis, screenshot understanding and computer use, and invoices fall under the first of these. A scan up to 2,576 pixels on its longer side now fits within the limit whole.

There is nothing to switch on: the support is automatic on Claude Opus 4.7 and needs no beta header. The developer should revisit token estimates, though, because images might use up to approximately 3x more image tokens than on prior models.